**One agent, two services, two different authentication headers**

Consider an agent that calls one service with a bearer token in `Authorization` and a second service that reads its key from a custom header. On a self-hosted Claude Managed Agents server, the egress gateway, the proxy that swaps sandbox placeholders for real secrets, handles only the first case by default. Allowing the second means listing both header names, the custom one together with `Authorization`. The list goes in `egress.swap_header_names`, or, for the Compose stack, in the `.env` variable `CMA_EGRESS__SWAP_HEADER_NAMES`.